**Q: I'm adding Claude Tag's Federated agent access to our key rotation schedule. Which secret of ours does Anthropic keep, and how often should we rotate it?**

There is nothing of yours to put on that schedule. With Federated agent access, Anthropic stores no long-lived credential for your systems. Each call carries a short-lived signed token, so no key of yours exists there to rotate or leak. The keys that do rotate are Anthropic's own signing keys, which Anthropic rotates itself. The system that verifies Claude Tag's identity tokens checks signatures against the public keys Anthropic publishes, so it needs to follow those keys as they change. The console shows the signing-key location with a copy button.